After pasting a long export from another AI service into Claude's memory import box, a grant writer named Denise wonders whether Claude stored the whole block as one lump and how she can check it. Her account lists Memory under Settings > Capabilities, so she has the legacy memory experience.

On legacy memory, clicking "Add to memory" submits the pasted text, and Claude extracts the key information from it and stores it as individual memory edits. Denise reviews those edits by clicking "Manage edits."

The review is worth doing for two reasons. Claude's memory focuses on work-related topics, so personal details unrelated to work may not be retained. Memory imports are also experimental and in active development, and Claude may not always incorporate imported memories successfully.